**Is there a special schema for lazy-loaded tools on the Claude API, or can I reuse the definitions I already have?**

Reuse them. A lazy-loaded tool, called a deferred tool, is a normal definition plus one field, `defer_loading`. It sits at the top level beside `name`, `description` and `input_schema`, not inside the schema:

```json
{
  "name": "get_weather",
  "description": "Get current weather for a location",
  "input_schema": {
    "type": "object",
    "properties": { "location": { "type": "string" } },
    "required": ["location"]
  },
  "defer_loading": true
}
```

A tool marked this way stays out of Claude's context until Claude discovers it through search. Your `tools` array therefore also needs a search tool, such as `tool_search_tool_regex_20251119`, and that entry must not be deferred. Tool search is available on Claude 4.5 and later models.